**Cases where a Zoom integration can skip WebSockets**

Existing HTTP infrastructure is one reason not to open a persistent WebSocket connection to Zoom. A small number of event notifications is another, and a preference for simpler setup is a third. Under any of these conditions, the partner-built Zoom plugin for Claude recommends webhooks instead of WebSockets. The recommendation appears in the plugin's own WebSockets reference skill, `setup-zoom-websockets`.